Late on a release day, a platform administrator named Wen wants a quick look inside an agent's memory store from the terminal. He has AWS credentials in his shell and does not want to write a program just to sign one request.

curl can do the signing. The List Memories endpoint in the Claude API beta for Amazon Bedrock can be called with AWS SigV4, the AWS request-signing scheme:

```bash
curl https://bedrock.$AWS_REGION.amazonaws.com/anthropic/v1/memory_stores/$MEMORY_STORE_ID/memories \
    -H 'anthropic-version: 2026-10-21' \
    -H 'anthropic-beta: managed-agents-2026-04-01' \
    --aws-sigv4 "aws:amz:$AWS_REGION:bedrock" \
    --user "$AWS_ACCESS_KEY_ID:$AWS_SECRET_ACCESS_KEY" \
    -H "x-amz-security-token: $AWS_SESSION_TOKEN"
```

The `--aws-sigv4` option names the region and the `bedrock` service, `--user` carries the access key ID and secret key, and the `x-amz-security-token` header carries the session token. Wen sets `MEMORY_STORE_ID` to his `memstore_...` ID before running it.